**Q: Combining GPL v3.0 code with code under version 3 of the Affero license is allowed, yes?**

Yes. Section 13 of the GNU General Public License v3.0, the license that the anthropics/skills repository's THIRD_PARTY_NOTICES.md reproduces for FFmpeg 7.0.2, gives this permission notwithstanding any other provision. You may link or combine any covered work (a work under the GPL) with a work licensed under version 3 of the GNU Affero General Public License into a single combined work, and convey the result. The GPL's terms continue to apply to the part that is the covered work. The special requirements in section 13 of the Affero license, which concern interaction through a network, apply to the combination as such.